A product designer wants to record a video of text appearing word by word in a chat. Instead, the screen stays blank for a few seconds and then the full paragraph lands.

She is running the road trip planner quickstart (anthropics/claude-quickstarts), which requests live previews with `event_deltas` on a Claude Managed Agents session's event stream. The quickstart names two possible causes for replies that arrive whole. The first is that the org's streaming gate is closed, in which case `event_deltas` is silently ignored and no error appears. The second is an older SDK, whose stream parser drops the `event_start` / `event_delta` events because it does not recognize them.

The fix addresses both: she confirms that her org is enrolled in the Managed Agents update, and she upgrades `@anthropic-ai/sdk`.